Shift change at a call center falls at 3 p.m., when one group signs out of the shared Windows desktops and the next signs in. Tomasz planned to swap the standard Claude package for the same-version offline one at 2:55.

That timing is dangerous for Claude Desktop on third-party (3P). From the moment the standard package is removed until the offline package is provisioned, no user on the device has Claude Desktop. During that gap, Windows can delete each user's folder, for example when the user signs in:

```
C:\Users\<user>\AppData\Local\Packages\Claude_pzs8sxrjxfjjc
```

Tomasz has to make sure that nobody signs in to Windows, signs out, or restarts the device until provisioning succeeds. He moves the work away from the shift change and provisions right after the removal.